**Negotiating 2026-07-28 with a fallback in Rust**

Trying `server/discover` first and dropping back to the 2025-11-25 `initialize` handshake lets a Model Context Protocol (MCP) client prefer the 2026-07-28 revision while keeping a legacy path. The Python and TypeScript tutorial clients behave like this, and the Rust one matches them by listing both versions in a lifecycle mode:

```rust
ClientLifecycleMode::Auto {
    preferred_versions: vec![ProtocolVersion::V_2026_07_28],
    legacy_version: Some(ProtocolVersion::V_2025_11_25),
}
```

In the `rmcp` SDK (3.4), this value is passed after the child-process transport to `config.serve_with_lifecycle`, and the call is awaited to get the session.